`agent_with_overrides` is a form of the `agent` parameter on a Claude Managed Agents session (beta in the Anthropic Java SDK). Normally the model, the system prompt and the tools come from the agent object, where they are set. Using this form, a session can override those settings, and the override applies to that one session only.